A nurse reviewer who recently joined a payer's investigations team wants to start a screening, but she isn't sure where the company keeps its processed claims or what format they are in.

Step 1 of the fraud-detection skill in Anthropic's anthropics/healthcare repository starts from that uncertainty. The skill tells Claude to open with "Where do your adjudicated claims live?" and then follow `LOAD-CLAIMS.md`, which walks Claude and the user from "I don't know" to a populated `data-cache/corpus.duckdb` under `$CLAUDE_HEALTHCARE_DATA/fraud-detection`, the skill's data directory. If her team already has a `.duckdb` file with the canonical tables defined in `claims-schema.sql`, Claude is told to use it directly. Once the claims are in place, the skill has Claude draft a brief with the corpusDb path, the quarter and the line of business, and confirm scope.